`mcp__claude_ai_Apollo_MCP__apollo_people_match` receives all available identifiers when the Apollo plugin's enrich-lead skill has Claude call it. Each parameter depends on what is known:

- `first_name` and `last_name` if the name is known
- `domain` or `organization_name` if the company is known
- `linkedin_url` if a LinkedIn URL is provided
- `email` if an email is provided

The skill also has Claude set `reveal_personal_emails` to `true`, and tell the user before the call that enrichment consumes 1 Apollo credit.